**KeyError on `status.reason`**

*Python script, Enterprise Frontier Safeguards case file, crashes on `case["status"]["reason"]`. Bad file?*

The file is probably still open. In this beta feature, `status.reason` appears only once `status.type` is `closed`. Even then it is `null` if Anthropic gave no reason, so handle both cases.

While you're there, check `enforcement_action`. It is `null`, or an object whose `type` names an action that Anthropic took before it sent the Safety Case. Any value other than `null` should raise an alert.

```python
status = case["status"]
if status["type"] == "closed":
    reason = status.get("reason")
    reason_type = reason["type"] if reason else None

if case["enforcement_action"] is not None:
    print("ALERT", case["id"], case["enforcement_action"]["type"])
```